Only the token, only the key, or possibly both: these are the three outcomes when a process holds a customer's OAuth access token from Linked billing (Claude Platform OAuth, in beta) and an API key too. The token travels alone from an Anthropic SDK client that received it at build time. The key replaces it in the `ant` CLI and in SDK clients that take the token from `ANTHROPIC_AUTH_TOKEN`. Any other client can send the pair. A request that includes the key loses the restriction to that one customer. The variable that brings the key in is `ANTHROPIC_API_KEY`.